**Q: Claude Mythos Preview with a task budget: where can I run that?**

Only the Claude API lists that combination. Task budgets are the beta Messages API feature that gives a model an advisory token total for an agentic loop, and Claude Mythos Preview is not among the supported models on Claude Platform on AWS, on Claude Models on Google Cloud (Anthropic managed or Google managed), or on Microsoft Foundry (hosted on Anthropic or on Azure). Other Mythos models reach further. Claude Mythos 5.2, Claude Mythos 5.1 and Claude Mythos 5 support task budgets on the Claude API, on both Google Cloud offerings and on Microsoft Foundry (hosted on Anthropic).